**Q: If I upload a picture of my dog and ask for a Slack GIF, does the slack-gif-creator skill always put that exact picture in the animation?**

Not always. Anthropic's slack-gif-creator skill, from the anthropics/skills repository, tells Claude to consider which of two things you want from an uploaded image. One is direct use, signaled by requests such as "animate this" or "split this into frames". The other is use as inspiration, as in "make something like this".

The skill loads the file with the PIL imaging library, and the image can then go into the GIF directly or serve only as a reference for colors and style:

```python
from PIL import Image

uploaded = Image.open('file.png')
# Use directly, or just as reference for colors/style
```